Marcus, an in-house counsel, prefers to be warned about aging reference material sooner than many skill authors allow. One skill he uses declares that its author's check is good for a year:

```yaml
freshness_window: 12 months
```

He wonders whether he is stuck with that figure.

He is not. In the legal-builder-hub plugin from Anthropic's claude-for-legal repository, `freshness_window` is the author's statement of how long a verification of bundled references holds. Users have their own freshness thresholds, set at cold-start, the plugin's first-run interview (`/legal-builder-hub:cold-start-interview`). Those thresholds can be tighter than the author's window, and whichever of the two is tighter wins.

The author's value acts as a ceiling, not a floor. If Marcus's threshold is shorter than 12 months, his threshold applies; if it is longer, the author's 12 months applies.